**`storage_not_attachable` and `storage_profile_mismatch`**

`storage_not_attachable` and `storage_profile_mismatch` are Admin API error codes for attaching a customer-owned Google Cloud Storage bucket under Enterprise Frontier Safeguards (beta). `storage_not_attachable` means the bucket isn't activated, or `external_storage_id` doesn't name External Storage (Anthropic's record of a bucket) in your organization. Activate the bucket or correct the ID and resend, or contact the account team if the `message` gives another reason. `storage_profile_mismatch` concerns user profiles: the bucket and the workspace must have the same one, or both have none. Follow its `message`.